**How do I get a list of workflow runs after my Managed Agents client reconnects?**

*My process crashed mid-session. Which endpoint returns the dynamic workflow runs so I can rebuild my state?*

There isn't one. Claude Managed Agents (beta, header `managed-agents-2026-04-01`) has no endpoint that lists dynamic workflow runs, the runs an agent starts to handle work with many pieces. You rebuild the picture from the session's event history.

List the session's events with the `types[]` filter set to two types:

- `workflow_run.created`
- `workflow_run.status_ended`

Match them up by `workflow_run_id`. Any run that has a `workflow_run.created` event but no `workflow_run.status_ended` event is still open. Put those IDs back into your set of open runs and carry on following the stream.